An IT administrator at a school runs a dozen mail automation scripts written by different people. She worries that one buggy script will crash and leave everyone's new mail unsynced.

The email-agent demo in anthropics/claude-agent-sdk-demos (Claude Agent SDK, TypeScript) isolates these scripts, which it calls listeners. `ListenersManager.checkEvent()` is the method that runs them when an event occurs, and it wraps each handler call in try-catch:

```typescript
try {
  console.log(`Executing listener: ${id}`);
  const context = this.createContext(listener.config);
  await listener.handler(data, context);
} catch (error) {
  console.error(`Listener ${id} failed:`, error);
  // Continue with other listeners, don't fail entire sync
}
```

When a handler throws, the error is logged together with the listener's ID. The other listeners still run and the email sync does not fail, so the administrator can find the faulty script in the log.